Inconsistent naming patterns within a collection of Agent Skills are something to avoid, for example a gerund name like `testing-code` next to a noun phrase like `pdf-processing`. Keeping to one pattern makes it easier to:

* refer to Skills in documentation and conversations
* work out what a Skill does from its name
* organize and search through multiple Skills
* maintain a skill library that is professional and cohesive